What a privacy policy says and what a company actually does can drift apart. To catch that, Anthropic's privacy-legal plugin (in claude-for-legal) searches outputs the team has already saved, namely privacy impact assessments (PIAs), reviews of data processing agreements (DPAs) and triage results, for points where policy and practice no longer agree. Any drift it detects leads to proposed edits that match reality. The skill that does this is `policy-monitor`:

```
/privacy-legal:policy-monitor
```